Priya leads a two-person engineering team at a logistics startup. She has read about AI agents, but she wants to get one running herself, starting with nothing, and then see how to find problems and keep watch on it once it is deployed.

A Code with Claude session titled "Build a production-ready agent with Claude Managed Agents" covers both parts of her goal. It is a hands-on build session for Claude Managed Agents. Participants deploy a production-ready agent from scratch, which matches Priya's wish to begin with nothing built. They then debug and monitor that agent live in the developer console, which addresses her question about what comes after deployment.

To follow the session, Priya can open its page at https://claude.com/code-with-claude/session/ldn-build-a-production-ready-agent-with-claude-managed-agents and choose "Watch recording."